**Q: Minimum cloud permissions for Claude Code self-hosted sessions to call models on AWS or Google Cloud?**

Each provider needs model access plus one narrow policy or role.

For Amazon Bedrock, submit use case details, then create an IAM policy that limits `bedrock:InvokeModel` and `bedrock:InvokeModelWithResponseStream` to the inference profiles your sessions use and the foundation models behind them.

For Google Cloud's Agent Platform (formerly Vertex AI), enable the API, request model access, and create a custom role containing only `aiplatform.endpoints.predict`.

Attach the policy or role to an identity that can do nothing else, since code running in a session can read the credential. Self-hosted environments, where your own runners execute Claude Code cloud sessions, are in public beta on Team and Enterprise plans.